The command `gcloud auth print-access-token` is a way to get a token when calling Claude Models on Google Cloud (Google managed) with cURL. It depends on the gcloud CLI's own login, which has to exist first. Either `gcloud auth login` or `gcloud init` establishes that login:

```bash
gcloud auth login
gcloud auth print-access-token
```

The Anthropic SDK client takes a different route and uses Application Default Credentials.